Marcus leads a five-person backend team. Three of his developers use Claude Code through the VS Code extension, and two prefer the Claude Code CLI in a terminal. He has started drafting two separate setup checklists because he assumes that each tool needs its own copy of the team's permission rules, hooks, and environment variables.

One configuration is enough. Permission rules, hooks, and environment variables are Claude Code settings, and the VS Code extension shares them with the CLI.

There are three ways to set them. An individual developer can put them in `~/.claude/settings.json`. Marcus can share them with his team. An administrator who needs them to apply across a whole organization can set them with managed settings. Whichever route Marcus picks, he can drop the second checklist for these three kinds of settings.